**Events test configs for the MCP Inspector**

`test-servers/configs/events-modern-http.json` sets up an MCP Inspector composable test server that reproduces the Events extension on the modern protocol era (MCP revision 2026-07-28). Its companion, `test-servers/configs/events-legacy-http.json`, is a legacy server that advertises Events non-conformantly. That server's `get_event_stats` tool reports `legacyRequests: 0`, confirming that the Inspector sent it no events requests. Launch either from the root of the built Inspector repository:

```bash
node test-servers/build/server-composable.js --config test-servers/configs/events-modern-http.json
```